**Why a session may miss an authorization server change for up to an hour**

An administrator changes a rule or revokes a token, yet a self-hosted Claude Managed Agents session keeps calling the MCP server. Two behaviors explain it. The servers hold on to the session's access token and reuse it until expiry is close, with one hour as the upper limit. Revoking an issued token also doesn't guarantee that it stops before expiring. Both apply to tokens obtained through workload authorization grants, which are in beta.